A startup founder shows her board a study document generated with Claude, and a board member asks whether this means regulators have effectively signed off on the trial.

It does not. The clinical-trial-protocol skill in Anthropic's `anthropics/healthcare` repository carries a disclaimer saying that it provides only a preliminary clinical study protocol, based on NIH/FDA guidelines and similar trials. According to that disclaimer, the output is not an official determination or approval from the FDA or an IRB, and it is not medical, legal or regulatory advice. It does not substitute for review by a professional biostatistician, and it does not replace an FDA Pre-Submission meeting. It also offers no guarantee of regulatory or clinical success. The accurate answer to the board is that the company holds a preliminary draft.